**Custom connector views and device features**

The views of a custom connector, meaning an MCP server added to Claude by its URL, can lose some device features while a developer tests them. The camera is one such feature. Developers testing a server this way before submitting it to Claude's Connectors directory should plan for the loss, so that a missing device feature in a view doesn't come as a surprise.